**Runbook: who does what once a compromised MCP tunnel is stopped (Claude Enterprise)**

This runbook covers an MCP tunnel in Claude Enterprise that has been archived after a compromise. Two people share the response: an Owner (the Owner or Primary Owner role) and the engineer who runs the tunnel stack, the software installed in your cluster or host. By this point the tunnel is archived, its logs are saved and the stack is stopped.

*Owner: clear out the connectors.* Open **Organization settings > Connectors** at https://claude.ai/admin-settings/connectors. Every custom connector that points at the tunnel domain gets removed. If this tunnel's connectors are already gone, move on.

*Engineer: report and investigate.*

1. Get in touch with your Anthropic account team. Archiving doesn't revoke setup tokens or connect tokens, so the Owner revokes them separately. If any of those revokes failed, include that in the report.
2. List each server that the tunnel routes to, and count authorization servers in that list. For each one, rotate the OAuth tokens and secrets that it issued.
3. Read two sets of logs for activity that you don't recognize: the tunnel stack logs that you saved earlier and the logs of your MCP servers.

*Both: bring service back.* After the stored credentials are deleted, rebuild or replace any cluster or host that could be compromised. Only then follow the Helm or Docker Compose setup for a new tunnel, with new tokens and a new certificate authority (CA). Archiving is permanent, so the connectors are added again with new URLs.